**I teach at a college and I'm working through Claude Academy's course on teaching AI Fluency. What is the lesson "AI's impact and your discipline" actually about?**

It's about how AI changes each academic field in its own way. Part of the Claude Academy course on teaching AI Fluency, the lesson looks at that impact across three areas of an educator's work: curriculum, pedagogy, and assessment. Its starting premise is that the effects differ from one discipline to another, so you're asked to examine your own field specifically. The lesson consists of a video, a set of key takeaways, and an exercise in which you talk the questions through with Claude.